An engineer at a market research agency compares two logs. Her screening server recorded a spreadsheet from an analyst on claude.ai, yet the analyst says he changed his mind and never pressed send.

Both accounts can be true. The agency uses file checks, an Inference hooks beta for Claude Enterprise organizations that passes details of uploaded files to the organization's AI security server. Those details go to the server when the member attaches the file, not when the member sends the message. The request, called a file frame, had already gone out by the time the analyst abandoned his draft.

The engineer should read each file frame as a record of an attachment and not as proof of a sent message. The agency should also tell members about the timing, so they know that attaching a covered file is the step that shares its details with the server.